The general counsel of a software company opens a demand for documents that came from a government agency rather than from an opposing law firm. He has handled requests in civil lawsuits and asks whether this one works the same way.

It does not, according to the subpoena-triage skill in Anthropic's claude-for-legal litigation-legal plugin. The skill lists the regulatory civil investigative demand, or CID, as its own type, issued by bodies such as the FTC, SEC, DOJ or a state attorney general. It describes a CID as having "Different rules, different posture; often more deferential but also more consequential."

He can share the CID with `/subpoena-triage`, which covers CIDs as well as subpoenas. The skill has Claude classify it separately, and its triage template advises engaging outside counsel for anything above routine third-party document scope.